`--reference-audio` is the `quickdesign` CLI flag that the `quickdesign` skill uses for voice continuity in multi-segment videos, which it makes by default with `seedance-2.0-r2v`. Claude generates Segment 1 first and then extracts its audio with ffmpeg:

```
ffmpeg -vn -acodec libmp3lame
```

The resulting mp3 is passed as `--reference-audio` to Segments 2 through N. The skill warns that without this step every segment picks a different voice.